For analyzing lakehouse data and getting insights from it, the Claude marketplace has an entry whose basis is Dremio's Model Context Protocol (MCP) server. Dremio describes that server as connecting AI agents to enterprise lakehouse data through its unified semantic layer. The entry is named Dremio Cloud, and its page in the marketplace offers an "Add to Claude" option.